During a product launch, an operations manager named Aisha wants one engineer in her Claude Enterprise organization freed from a daily spending cap. Her workaround so far has been typing in an absurdly large number.

Set Spend Limit (`POST /v1/organizations/spend_limits`, a beta Claude API method) has a direct way to say "no limit": pass `null` as `amount`.

```json
{
  "amount": null,
  "scope": {
    "type": "user",
    "user_id": "user_01WxYzAbCdEfGhJkMnPqRsTu"
  },
  "period": "daily"
}
```

This sets an explicit no-limit override for that scope and that `period` only. Each period resolves independently, so a weekly or monthly cap on the engineer still applies after this request. The option does not extend to a Claude Console organization's `organization` and `workspace` limits, which always carry an amount.